`"disabled"` and `"log_only"` are the two non-default values of `memory_sync_deletions`, the `EnvironmentWorker` option (TypeScript `memorySyncDeletions`, Go `MemorySyncDeletions`) for memory stores in self-hosted Claude Managed Agents sandboxes (beta). They serve different purposes. With `"disabled"`, the worker never deletes anything from the store. With `"log_only"`, it performs the checks that `"enabled"` mode performs, then logs what it would have deleted and stops there. That log lets you observe your workers' deletion decisions before you trust the enabled mode.